**`user.message` as a channel for outside text**

`user.message` events can bring text from outside your control to an agent in Claude Managed Agents (beta, header `managed-agents-2026-04-01`), for example when your application relays someone's message. State where the text came from whenever you relay it. Doing so reduces the risk without eliminating it. The `auto` permission policy can still treat relayed text as an instruction from you.